Section 6(e) of the GNU GPL v3.0 permits conveying object code by peer-to-peer transmission. The condition is that other peers are informed where the object code and Corresponding Source (the source code needed to generate, install, run and modify the work) are offered to the general public at no charge under subsection 6d. Section 6 adds that a separable portion of the object code need not be included in conveying the object code work when its source code is excluded from the Corresponding Source as a System Library. The anthropics/skills repository reproduces these terms for FFmpeg 7.0.2 in THIRD_PARTY_NOTICES.md.